A core facility manager is writing onboarding notes for new staff who will process public sequencing studies. She wants to give them the order of operations from an accession number through to a running analysis.

The GEO/SRA data acquisition guide in the nextflow-development skill, part of Anthropic's bio-research plugin, lays the job out in five steps:

1. Fetch study information.
2. Review sample groups.
3. Download FASTQ files, which hold the raw sequencing data.
4. Generate a samplesheet compatible with nf-core pipelines.
5. Run the nf-core pipeline.

The first two steps come before any download, so staff see the metadata and estimated sizes before choosing what to fetch. The first four steps each have a subcommand of `scripts/sra_geo_fetch.py`, namely `info`, `groups`, `download` and `samplesheet`. For study GSE110004, the sequence opens with these commands:

```bash
python scripts/sra_geo_fetch.py info GSE110004
python scripts/sra_geo_fetch.py groups GSE110004
```